**Q: Content-strategy skill: which systems, how far back, which fields?**

The content-strategy skill in Anthropic's Small Business plugin pulls sales data from an authenticated connector, meaning a linked account, and the user picks which one: QuickBooks, PayPal or Square. The date range is the last 90 days. A business with less than 90 days of records gets its full available history pulled instead. From that data Claude extracts four fields: the product or service name, the date sold, the revenue and the quantity. Those fields feed the analysis of top performers and slow movers behind the skill's 30-day content brief.